A QA tester, Olu, wants a steady test tone in his team's Windows Zoom Video SDK sessions, one that carries on smoothly even though audio goes out in small pieces.

The `GenerateSineWave` helper of the `VirtualMic` class, in the Zoom plugin's Send Raw Audio example in Anthropic's knowledge-work-plugins repository, writes 16-bit samples as amplitude × sin(2π × frequency × t), with an amplitude of 16000, about 50% volume. A static `phase` counter advances by the chunk's sample count, so each chunk picks up where the previous one ended:

```cpp
short* samples16 = reinterpret_cast<short*>(buffer);
static int phase = 0;
const double amplitude = 16000;  // ~50% volume
const double twoPi = 2.0 * 3.14159265358979323846;

for (int i = 0; i < samples; i++) {
    double t = (double)(phase + i) / SAMPLE_RATE;
    double value = amplitude * sin(twoPi * frequency * t);
    samples16[i] = (short)value;
}
phase += samples;
```

`SAMPLE_RATE` is 32000.